**I made a doc with Claude on my work laptop last week and now I can't remember which chat it was in. Do I have to scroll through my history?**

You don't need the chat. Open the Artifacts page in the Claude sidebar. An artifact is anything Claude builds and keeps open beside your conversation, such as a doc, deck, or design, and each one you make is saved on that page no matter where you started it. That holds for artifacts begun on the web, in the desktop app, in the mobile app, or in Claude Code. You can reopen your doc from any device, so your phone or home computer works as well as the laptop.